"Can I just paste the script into the page today?" asks a junior web developer who has been handed a museum's visitor-help bot on his first week. For a Zoom Virtual Agent integration, one step comes earlier. The virtual-agent skill of the Zoom plugin, a partner-built Claude plugin in anthropics/knowledge-work-plugins, puts provisioning first in the lifecycle: the bot flow and the campaign/entry configuration are set up before anything is embedded.

Embedding is the second step. The developer adds the snippet for the Zoom Campaign SDK (`zcc-sdk.js`) to the host app, which here is the museum's website, and supplies its runtime config. The skill names three parts of that config: `apikey`, `env` and user context. He should check that the bot flow and the campaign/entry configuration have been provisioned, then embed the snippet with those three items.